**Per-minute data across many days after a Claude Enterprise migration**

A single call to the legacy Claude Enterprise `usage_report` or `cost_report` could fetch as much as 31 days of minute-level buckets, and it could omit the end time while setting `bucket_width`. After a move to the beta Usage and Cost Analytics API, a week of minute-level data has to be split into several requests, because each `1m` request is capped at 24 hours. Every bucketed request also needs an explicit end: sending `time_bucket_width` makes `ending_at` mandatory.